**Code review: a pull request that upgrades the Anthropic C# SDK to version 13**

A team's C# application calls Claude through Anthropic's C# SDK (software development kit), whose code is kept in the `anthropics/anthropic-sdk-csharp` repository. One engineer opened a pull request moving the application to version 13 of that SDK, with this description:

> Upgraded the SDK to version 13. I read the migration document in the SDK's repository. It listed no steps, so I changed only the version number.

**Reviewer's comment.** The conclusion doesn't follow from that document. The migration document in `anthropics/anthropic-sdk-csharp` carries no upgrade steps of its own, so its brevity says nothing about how much work the move to version 13 involves. Its whole content is a referral: anyone upgrading to version 13 is sent to the migration guide in the Claude API docs. Please work through that guide against our code before this merges.

**Author's reply.** Understood. I treated the repository document as the guide, when it only links onward. I'll use the Claude API docs as the reference for this upgrade.

**Revised description:**

> Upgraded the Anthropic C# SDK to version 13 by following the migration guide in the Claude API docs, which is where the SDK's repository directs developers for this upgrade.